A regional sales analyst keeps her quarterly numbers in Tableau and does much of her other work with Claude. She wants to look through what her team has already built in Tableau, then change one workbook and start another, and she wonders whether Claude can be connected to that material at all.

The Tableau plugin in the Claude marketplace covers this kind of work. Its listing describes it in one line: "Explore Tableau content and generate/modify Tableau workbooks through the hosted Tableau MCP server." That gives her three activities: exploring Tableau content, generating Tableau workbooks, and modifying Tableau workbooks. All three go through the hosted Tableau MCP server, which is the route the plugin uses to work with Tableau. She can find the plugin's page at claude.com/marketplace/plugins/tableau.